**When tracing environment variables have no effect on an Anthropic Java client**

If OpenTelemetry settings placed in environment variables seem to be ignored by a Java application calling the Claude API, check how the client was constructed. The Anthropic Java SDK picks up those variables under one condition only: the client must be built with `fromEnv()`. Look for either `AnthropicOkHttpClient.fromEnv()` or a builder chain that begins `AnthropicOkHttpClient.builder().fromEnv()`, and add the `fromEnv()` step if neither is present.